# Pairing session: a library bot leaves Claude Haiku 5.5 for Claude Sonnet 5.6

Two developers are moving a Python catalog assistant that always forced a `find_book` tool.

**Ines:** My first request came back as a 400: `tool_choice: type "tool" and "any" are not supported for this model.`

**Tomas:** Claude Sonnet 5.6 has no forced tool use, and the token counting endpoint gives the same error. Switch to `auto` and name the tool in the message.

```python
client.messages.create(
    model="claude-sonnet-5-6",
    max_tokens=16000,
    output_config={"effort": "medium"},
    tools=[{**tool, "strict": True} for tool in tools],
    tool_choice={"type": "auto"},
    messages=[
        {
            "role": "user",
            "content": "Is Middlemarch on the shelf? Use the find_book tool.",
        }
    ],
)
```

**Ines:** Why the effort level and the large `max_tokens`?

**Tomas:** Thinking counts toward `max_tokens` on Claude Sonnet 5.6. Without an effort level and room to think, the response can end before the tool call.

**Ines:** And does `strict` need anything else?

**Tomas:** Each object in the tool's schema needs `additionalProperties: false`. Strict tool use accepts only a subset of JSON Schema, so we review the schema keywords and update the response handling as well. That comprehension marks every entry, which works while `tools` holds only `find_book`. Keep `strict: true` for tools that need it, and remember that the MCP, computer use and browser use toolsets don't accept it.

**Ines:** What changes in the loop?

**Tomas:** It reads the stop reason first. We run the lookup only at `tool_use`. At `schema_enforcement_failed`, which signals output that didn't match the schema, we throw the response away and retry a limited number of times. If we later add a JSON output, we use it only at `end_turn`. Under `auto`, Claude Sonnet 5.6 can also reply without calling `find_book`, so we need a branch for that.